**Which setting turns on web access for the grader? I've tried leaving both domain lists off and it still never looks anything up.**

None of the web tool settings does that. In a Claude Managed Agents (beta) outcome-driven session, the grader runs without `web_search` and `web_fetch`, whatever you configure. Omitting `allowed_domains` and `blocked_domains` removes the per-tool domain restriction for the agent's web tools, but the grader never has those tools in the first place. Adding domains to an allowlist, or changing `max_content_tokens` (the cap on fetched content) or `user_location` (search localization), has no effect on it either. Choose those values for the agents that search and fetch, and expect the grader to work without either web tool.